Caller identity does the binding on platforms that lack workspaces. This concerns anyone who calls Claude through Amazon Bedrock, through Amazon Bedrock's bedrock-runtime, or through the Google managed version of Claude Models on Google Cloud. A refusal there can issue a token that a retry on a fallback model redeems, and that token is tied to the identity of the caller. The token is part of fallback credit, a Claude Platform feature in beta (header `fallback-credit-2026-07-01`).